"How much do I write at the top?" asks Lucía, who runs a pottery studio and is drafting a plan for a class-booking app that a coding agent will build. The `overview` part of `BUILD_PLAN_TEMPLATE.md`, in the archived repository anthropics/riv2025-long-horizon-coding-agent-demo, gives a length and a checklist. It asks for 3-5 paragraphs that cover four things.

First comes what the application does and who it is for. Second are the key user workflows and the value proposition. Third is the high-level architecture choice: monorepo versus separate repos, and monolith versus microservices. Last is how the frontend and backend communicate, with a REST API via an environment variable and GraphQL given as examples. For Lucía, the opening paragraphs would describe her students and how they book a class, and the later ones would settle the architecture.